An amateur astronomy app has a lookup function that hands Claude each observing guide as one long string. The answers are accurate, but nothing in the response says which guide they came from.

Returning the guide as a search result on the Claude Messages API makes it citable by its source and title. With the Python SDK, the tool's output goes back in a `user` message:

```python
from anthropic.types import (
    SearchResultBlockParam,
    TextBlockParam,
    ToolResultBlockParam,
)

message = {
    "role": "user",
    "content": [
        ToolResultBlockParam(
            type="tool_result",
            tool_use_id="toolu_01A09q90qw90lq917835lq9",
            content=[
                SearchResultBlockParam(
                    type="search_result",
                    source="https://example.com/guides/moon",
                    title="Observing the Moon",
                    content=[
                        TextBlockParam(
                            type="text",
                            text="Club moon-watching sessions start at 8 p.m.",
                        )
                    ],
                    citations={"enabled": True},
                )
            ],
        )
    ],
}
```

Here `tool_use_id` is the `id` of the `tool_use` block being answered. Once a `tool_result` contains a `search_result`, all of its blocks must be of that type. An extra note belongs inside a result's `content` array as another text block, where it is also citable.